**Describing a stock price lookup to Claude**

Suppose your application can fetch a stock price for a ticker symbol and you want Claude to be able to ask for it. You tell the model what the function is called, what it does and what input it takes:

```json
{
  "name": "get_stock_price",
  "description": "Get the current stock price for a given ticker symbol.",
  "input_schema": {
    "type": "object",
    "properties": {
      "ticker": {
        "type": "string",
        "description": "The stock ticker symbol, e.g. AAPL for Apple Inc."
      }
    },
    "required": ["ticker"]
  }
}
```

This object is a client tool definition, meaning a tool that your own code executes, and it belongs in the `tools` array of a Claude Messages API request. You can leave out `description`, but supplying it alongside `name` and `input_schema` is strongly recommended.